**Surely a bearer token beats an API key when the `ant` CLI finds both in the environment?**

It goes the other way. With `ANTHROPIC_API_KEY` and `ANTHROPIC_AUTH_TOKEN` both set, the `ant` CLI sends the API key, and the Anthropic SDK does the same. An `org:admin` access token stored in `ANTHROPIC_AUTH_TOKEN` is picked up only once the API key variable is gone:

```bash
unset ANTHROPIC_API_KEY
```

This matters for Admin API work such as adding or removing workspace members. If the leftover API key is scoped to a single workspace, it's the credential that gets sent, and keys of that kind don't work on the Admin API's workspace endpoints. Clear the variable first, then run your command or script.